A draft that covers the right points but doesn't sound like the company can be brought in line by showing Claude what the company actually sounds like. Two or three representative pieces are the suggested amount, such as successful emails from the previous quarter. With those uploaded to the conversation on Claude.ai, Claude picks up their tone, structure and phrasing patterns and reproduces them in the revision. Claude Academy presents this technique under the name "Match existing brand voice."